YMCA South Australia's risk assessment skill for Children's Services is a custom Claude skill, one of the tools the nonprofit built to encode its own procedures. It reads a site's draft risk assessment, compares it to the legislation, and determines whether the controls are specific enough to that location. Its output is a set of coaching questions that address the gaps. Regan Marshall, IT Manager at YMCA South Australia, said this distinction mattered: Claude was reviewing a draft and coaching the site director on what to fix, and it was not producing the assessment.